**Sketching the timeline on a whiteboard**

Before building a tool that audits a solar installer's site surveys with many agents, a developer draws the sequence for teammates and gets stuck on who acts when.

A workflow run in Claude Managed Agents (beta) follows this order:

1. The agent that the session runs writes a workflow, a program that runs many agents, and starts a run.
2. The server runs the workflow in the background.
3. The program passes results on, from agent to agent and from one phase (a named stage) to the next.
4. When the run ends, the session's agent gets a turn to read what the run did. It can then answer you or start another run.

Step 4 deserves a dashed line on the whiteboard. In some cases that turn comes later, and in some it doesn't come, so the tool shouldn't count on an immediate reply.